**What to install before compiling Zoom's Windows sample apps**

Version 10.0.19041.0 is the minimum Windows SDK for compiling Zoom's official Video SDK sample applications on Windows; later versions also qualify. Alongside it, a developer needs Visual Studio 2019 or Visual Studio 2022. The remaining item comes as a download from the Marketplace: the Zoom Video SDK. These three requirements are what the samples reference in the Zoom plugin for Claude lists under Prerequisites for building the Zoom Video SDK Windows samples.